**Loading `.env` values into a TypeScript MCP chatbot**

Variables saved in a `.env` file, such as the Anthropic API key, have to be loaded before the client in the TypeScript Model Context Protocol (MCP) tutorial can use them. One call near the top of `index.ts` handles this, with `quiet` set to `true`:

```typescript
import dotenv from "dotenv";

dotenv.config({ quiet: true });
```

For calling Claude, the file uses `import Anthropic from "@anthropic-ai/sdk";`. Its `readline` module is taken from the promises path, written as `import readline from "readline/promises";`.